**Which models can use async tools?**

*Need the list of Claude models that accept `status: "running"` tool results on the Messages API.*

That feature is called async tools: you answer a slow tool call at once and send its outcome later. The model has to support it, and Claude Opus 4.8 and newer models do:

- Fable: `claude-fable-5-2`, `claude-fable-5-1`, `claude-fable-5`
- Mythos: `claude-mythos-5-2`, `claude-mythos-5-1`, `claude-mythos-5`
- Opus: `claude-opus-5-6`, `claude-opus-5-5`, `claude-opus-5`, `claude-opus-4-8`
- Sonnet: `claude-sonnet-5-6`, `claude-sonnet-5-5`, `claude-sonnet-5`
- Haiku: `claude-haiku-5-5`

Async tools need no beta header of their own. For a model released after these, read `capabilities.async_tools.supported` from the Models API on the Claude API.